`computer_toolset_20260801` is the type that enables computer use in a Claude API request. Its entry needs nothing beyond `type`:

```json
{
  "tools": [{ "type": "computer_toolset_20260801" }]
}
```

The entry takes neither a `name` nor display dimensions. Coordinates are expressed in the pixel space of the screenshots that the application returns. To switch off individual actions, a developer uses the entry's `configs` field.